A developer maintains a shared gateway that routes many internal tools, from a meeting summarizer to a code helper, to Claude on Google Cloud's Agent Platform. She is writing the rules for which traffic may have encrypted copies stored in the company's buckets, and she drafts a line saying that anything goes as long as the cloud contract allows it.

That line is too broad for Enterprise Frontier Safeguards (EFS), the beta feature that holds those encrypted prompts and responses in Cloud Storage. EFS on Google Cloud's Agent Platform must not be used for traffic that includes protected health information (PHI). The prohibition stands even when the customer has a Business Associate Agreement (BAA) with its cloud provider.

Her gateway rule should state the exclusion without exceptions: requests containing PHI stay out of EFS, and an agreement signed with the cloud provider does not change that.